**Q: I've got a long list of URLs that I want to run a Botify tool on from Claude. My understanding is that the Botify plugin has a way to do that without the whole list landing in the chat. Have I got that right?**

Yes. That job belongs to `botify-mcp`, one of the skills in the Botify plugin for Claude. The skill guides Claude to call the tools of Botify MCP, Botify's connection for AI assistants, correctly. It also guides Claude to fan a tool out with `batch_run`, so that lists of URLs or rows never enter the conversation. Its description says to use it whenever the user is on the Botify MCP or asks to run a tool on many URLs, which matches your case.